**`issuer` in `bootstrapOidc`: full discovery URL? Trailing slash?**

*I have `https://idp.example.com/tenant/.well-known/openid-configuration`. Paste as is into Claude Desktop's config?*

Trim it first. The `issuer` field of `bootstrapOidc`, the Claude Desktop key for signing in to a bootstrap server through OpenID Connect, takes your identity provider's discovery URL without `/.well-known/openid-configuration`. Your example becomes `https://idp.example.com/tenant`.

The trailing slash depends on your provider. Open the discovery document and look at its own `issuer` value. If that value ends with a slash, end yours with a slash too, as in `https://idp.example.com/tenant/`. The issuer has to be HTTPS and offer OIDC discovery; the alternative is to set `authorizationUrl` and `tokenUrl` instead.